`thinking` blocks go back to Claude Opus 5.6 in the positions where they first appeared. When Messages API code resends a conversation, it must neither filter them out nor move them. The rule includes empty blocks, and it includes progress updates, the `thinking` blocks that hold text between tool calls. Returning every one in place is part of preparing code for the model's append-only requirement, under which earlier turns stay unchanged.